`alwaysLoad` is a boolean option of `createSdkMcpServer()`, the TypeScript Agent SDK function that creates an in-process MCP server. When it is `true`, the server's tools stay in the initial prompt instead of being deferred behind tool search. It combines with the per-tool `alwaysLoad` field in the `extras` argument of `tool()`.

```typescript
const server = createSdkMcpServer({
  name: "search-server",
  tools: [searchTool], // created with tool()
  alwaysLoad: true,
});
```